Fictional release history serves as test data in the On-Call Kit, Anthropic's reference implementation for putting Claude in a team's incident channel. One excerpt mimics a #releases channel, with timestamped lines running from 2026-05-16 to 2026-06-29 that cover deploys, a release, a config change, a node image bump and a forward-fix. For example:

```
[2026-05-23 11:02] config: skip-filter rules updated (PR #8811)
[2026-06-28 12:44] forward-fix for PR #8804 merged (build green)
```

These pull requests and dates are invented samples, and the heading marks the feed as FICTIONAL. The excerpt is stored in the anthropics/oncall-kit repository as `test-fixtures/corpus/releases-feed.md`.